**Design note: who can do what with smart reports**

Smart reports analyze how a team uses Claude and are available on Claude Enterprise plans. Different actions carry different requirements, so being able to read a report doesn't imply being able to enable the feature, hand out access, or change a spend limit.

| Action | Requirement |
|---|---|
| Enable smart reports for the organization | Primary Owner or Owner |
| Create and view reports | Primary Owner, Owner, Admin, or a custom role with Analytics view access |
| Delegate access to team leads or department heads | Primary Owner, Owner, or a custom role with both Analytics and Identity & Access permissions |
| Raise a spend limit from a report | Billing permission and the report's attributed view |

**Enabling** has the narrowest role list. The "Smart reports" toggle sits in the Analytics section of **Organization settings > Capabilities** and starts in the off position. When an Owner or Primary Owner switches it on, admins with analytics access gain the feature.

**Delegating** lets a specific team lead or department head run reports without becoming an admin. The Admin role appears in the list for creating and viewing, but not in the list for delegating. For a custom role, Analytics permission must be paired with Identity & Access.

**Raising a spend limit** starts in the Recommendations section, which identifies people whose work is being held back by their limit. A viewer who has billing permission and is in the attributed view can raise the limit there. A viewer who meets only one of the two conditions cannot do so from the report.